Finance has asked the team behind a veterinary clinic's appointment assistant to spend much less on Claude. The developer's first idea is to remove the most capable model altogether, but a few tangled multi-pet, multi-vet bookings seem to need it.

Claude Platform offers a middle path called a multimodel strategy. The application keeps a frontier model, meaning one of the most capable models, and pairs it with a lower-cost model. The work is then divided so that most tokens are billed at the lower rate.

For the clinic, that could mean Claude Haiku 5.5, the starting point for the lowest latency and price, handling routine bookings, with Claude Opus 5.6 kept for the difficult ones. Two arrangements are common: an executor that escalates hard decisions to an advisor, or an orchestrator that delegates bulk work to lower-cost workers.